**Decision guide: does the Autofix Bot plugin cover your review needs?**

A developer browsing the Claude marketplace can check a need against what the Autofix Bot listing (claude.com/marketplace/plugins/autofix-bot) describes. DeepSource Corp makes the plugin, which works as a code review agent. Four common needs line up with its description as follows.

*You want known flaws found in the packages your project uses.* The listing says the scan reaches dependencies as well as your own code. It looks for CVEs (Common Vulnerabilities and Exposures), the public catalogue entries for known security flaws.

*You suspect that a credential was left in the code.* Hardcoded secrets, such as a key typed directly into a file, are one of the three things Autofix Bot detects.

*Your concern is a weakness that an attacker could use.* Security vulnerabilities are another of the plugin's detection categories.

*The code works, but you want flaws in how it is written pointed out.* Code quality issues complete the set, alongside vulnerabilities and secrets.

As for how the CVE scanning is done, the listing credits a combination of 5,000+ static analyzers, tools that examine code without executing it. That number comes from the marketplace listing itself, whose wording is: "Combines 5,000+ static analyzers to scan your code and dependencies for CVEs."